**Q: No contract value in the MSA. What choices do I get from vendor-agreement-review?**

You get three. When a vendor MSA (master services agreement) states no value, the `vendor-agreement-review` skill in Anthropic's commercial-legal plugin has Claude offer these options before routing the deal to an approver:

1. Paste the Order Form value. This is the preferred option, and the figure is used for both routing and the memo.
2. Say whether the deal is above or below the escalation threshold. Routing follows your answer, and the memo flags that it was assumed without an annual contract value (ACV) in hand.
3. Route conservatively to the higher approver regardless, which the skill calls "safer for a review you haven't priced."